Triggers, state kept across sessions, tools and computer use, and the points where a person checks in: these are the pieces listed for building an agent that carries work forward without being prompted. Such an agent is called long-running and event-based, and Anthropic and Rogo cover its construction in the on-demand webinar "Building Long-Running Agents for Finance with Rogo and Claude".